**Q: What's the call to take a Claude Tag Bundle off a Slack channel, and what do I get back if my cleanup job runs it twice?**

Detach Bundle does it. In the Claude Tag API, a Bundle's attachment to a Slack channel or Slack workspace is a Bundle Target, and you detach by sending `DELETE` with that target's identifier:

```
DELETE /v1/organizations/claude_tag/bundles/{bundle_id}/targets/{target_id}
```

The endpoint works for both channels and workspaces. A repeated detach returns 404, so the second run of your cleanup job will see that status for a target it already removed. Attaching treats repeats differently: attaching a Bundle to a channel or workspace it is already attached to returns the existing Bundle Target.